The proposal-builder skill in Anthropic's Small Business plugin defines a fallback proposal structure, used when the owner has no template of their own. It has ten sections in a fixed order:

1. Header
2. What you asked for
3. What we'll do
4. What's not included
5. Assumptions
6. Investment
7. Timeline
8. Terms
9. Next step
10. Signature block